**Q: The subagent analyzing my Claude app's eval says it found "a major failure pattern" and has a fix ready. Sounds great, but how do I know it's major?**

Have it put numbers on the pattern before it proposes anything. In eval hill-climbing, the analyzer subagent states how many train cases (the ones it is allowed to read) show the failure behavior and how much of the target metric is lost across them. That loss is the ceiling, because a fix can gain no more than the affected cases currently lose. If the pattern costs 6 points across its cases, a perfect fix recovers at most 6. Put the requirement in the prompt:

> Say how many cases show the behavior and how much `<metric>` it costs across them.